Average and typical savings diverged on Humanity's Last Exam (HLE) when Anthropic gave a single Claude Opus 5.5 agent on the Claude API a time-matters sentence and an elapsed-time clock. Average time fell 43% and average cost 37%, against 14% and 9% for the typical (median) question. The gap arose because the changes cut short a few very long questions. A team configuration, with a lead agent able to start helpers, saw typical-question time move by 3% or less and no clear change in score.